**If I skip the EU system inventory in the ai-governance-legal interview, does it skip the questions about our AI use too?**

No. The plugin's cold-start interview asks a set of high-level context questions whichever way you decide on the inventory. They are meant to be asked lightly, to size the practice. The interview wants to know what kind of AI touches the company today (generative, classification, recommendation, automation or something else) and who experiences it, whether customers, employees, candidates or no humans. It asks whether you train or fine-tune models or only consume third-party AI, and whether you have a model card, system card or similar documentation practice. The last two questions cover who manages vendor AI relationships and whether AI is used in decisions that affect employees or customers.